**Keeping an avatar's lo-fi look during a reference edit**

An avatar's lighting, grain and lo-fi authenticity can vanish when a reference image is modified for a talking-avatar video. The cause, as the quickdesign plugin (anthropics/claude-plugins-community) describes it, is compose-style phrasing: a nano-banana-2 prompt that opens with `Compose a vertical 9:16 frame...` yields a newly generated picture with an AI look. To prevent this, the plugin's UGC video pipeline has Claude phrase these prompts with edit-style verbs instead, starting them as `Edit @Image1: ...`, where `@Image1` names the existing reference image.